**Step 4 (green phase) in the test-driven development example**

Step 4 of the test-driven development example in the appendix (Chapter 08) of Anthropic's guide "Scaling agentic coding across your organization" is called the "green phase". It comes after Claude Code has generated the implementation of `AuthSystem`, the example's user authentication class. The developer runs the test file a second time, and the expected result is that every test passes.

```
pytest tests/test_auth_system.py -v

# Expected output: All tests pass!
```